**`inference_data_privacy` defaults**

`inference_data_privacy`, the Create Workspace parameter for human review and storage of retained inference data and transcript copies, can be omitted from a request to the Claude API's beta endpoint `POST /v1/organizations/workspaces`. In that case `human_review` defaults to `enabled`, and `safeguards_storage` and `transcripts_storage` both default to `internal`. One exception exists: with zero data retention, `safeguards_storage` defaults to `none`. Sending the parameter requires `efs-2026-10-01` in the `anthropic-beta` header. The standard defaults correspond to:

```json
{
  "human_review": {"type": "enabled"},
  "safeguards_storage": {"type": "internal"},
  "transcripts_storage": {"type": "internal"}
}
```